**Waiting works in a script but not in the editor**

Darius, a build engineer, runs a nightly `claude -p` job in which Claude hands a review to a helper and holds for the answer. The same request in his VS Code session sends the helper off to work on the side, and he cannot see why.

Whether Claude can wait for a subagent, a delegated assistant with its own context window, depends on where Claude Code runs. With `claude -p` and the Agent SDK, Claude can wait on its own judgment or when asked. In an interactive terminal session, VS Code, and desktop app sessions on Darius's machine, fork mode is on by default, and he has to turn it off by setting `CLAUDE_CODE_FORK_SUBAGENT` to `0`. Alternatively, setting `CLAUDE_CODE_DISABLE_BACKGROUND_TASKS` to `1` makes Claude wait, but it also turns off background commands.